`anthropic_workspace` is an Anthropic Terraform provider resource that manages a Claude Platform workspace. Despite the name, it has nothing to do with Claude Tag or with Slack workspaces. For Claude Tag (beta, Claude Enterprise organizations only), the provider has no resource that connects a Slack workspace and none that creates a Bundle. You can do both of those in claude.ai.